**What a Helm timeout does and doesn't stop**

A `helm upgrade` timeout ends Helm's wait but not the database migration of self-hosted Claude Managed Agents. The migration's Job keeps running on Kubernetes, and another attempt restarts any unfinished index build. Read the migration log and check the Job's status before retrying, with `$server` set to the server Deployment's name in the same terminal:

```bash
kubectl -n cma-server get job $server-migrate
```

When the log shows no problem, a large database might only need more time. Wait for the Job to finish, then run `helm upgrade` again.